The Agent SDK from Anthropic lets you build your own agents that are powered by Claude Code's tools and capabilities. It is the option intended for fully custom workflows. With the Agent SDK, you have full control over three things: orchestration, which tools the agent can access, and the permissions it operates under.